Harness, a plugin in the Claude marketplace, covers what its listing calls numerous resource types on the Harness Platform. The listing groups them into four areas: CI/CD (continuous integration and continuous delivery), GitOps (running operations from Git repositories), security, and FinOps (managing cloud spending). It says that all of these are reached through conversation with Claude.